**Reviewing a PR with a hand-written paging loop over Claude message batches in C#. The author awaited both `HasNext()` and `Next()`. Is that right?**

Only `Next()` gets an `await`. In the Anthropic C# SDK's manual pagination loop, `HasNext()` is called plainly inside the `if`, while `Next()` is awaited because it requests the following page. With `client` as an `AnthropicClient`, the loop should look like this:

```csharp
var page = await client.Messages.Batches.List();
while (true)
{
    foreach (var item in page.Items)
    {
        Console.WriteLine(item);
    }
    if (!page.HasNext())
    {
        break;
    }
    page = await page.Next();
}
```

Check the order too: the loop processes `page.Items` with an ordinary `foreach` first, breaks when `HasNext()` is false, and otherwise reassigns `page` to the result of `Next()`.